**Async tools: minimum setup on the Messages API?**

Two pieces. First, declare the wait tool in the request's `tools`; Claude calls it when it has nothing else to do or say until a result arrives, and your application answers it. Second, when Claude calls your slow custom tool, reply with a `tool_result` block whose `status` is `"running"`. That running result leaves the call open, so Claude keeps working, and your application sends the final result in a later message.

Confirm model support before building. Async tools work only on select models, and the list depends on the platform. The Claude API lists 14 models, for example, while Microsoft Foundry (hosted on Azure) lists 7.